Noor's event-planning tool assumed that Claude reasons once, at the start, so her parser treats the first block of every later reply as plain text. It works on some runs and breaks on others.

With adaptive thinking (`thinking={"type": "adaptive"}`) in the Claude API, Claude Sonnet 5.5 may or may not think again after reading a tool result or between tool calls. This is called interleaved thinking, and it needs no beta header. Any assistant turn can therefore hold thinking blocks, and none is guaranteed to. Her Python SDK code should select blocks by type:

```python
thinking_blocks = [b for b in response.content if b.type == "thinking"]
text_blocks = [b for b in response.content if b.type == "text"]
```

For the history, she appends the whole `response.content` as the assistant turn. Every earlier block goes back unchanged on each follow-up request, whether or not Claude Sonnet 5.5 thought again.